# Choosing how to change the model in Claude Code

Claude Code gives you three ways to pick which Claude model it uses. The right one depends on where you run Claude Code and how long the choice should last.

**You are already in a session and want a different model now.** Type `/model`. An interactive menu of models opens, and the one you select takes effect immediately. This is the simplest of the three methods, and it works in Claude Desktop as well as in the terminal.

**You want a particular model for one terminal session only.** Open a fresh terminal session and launch Claude Code with the `--model` flag followed by a model ID, the exact string that identifies a model. For Opus 5.5:

```
claude --model claude-opus-5-5
```

The choice covers that session only.

**You want the same model by default every time you start Claude Code in a terminal.** Set the `ANTHROPIC_MODEL` environment variable in your shell's config file, which makes your preferred model the permanent default.

| Method | Purpose | Where it applies |
|---|---|---|
| `/model` command | Instant change | Claude Desktop and terminal |
| `--model` flag | One-time change for a session | Terminal sessions |
| `ANTHROPIC_MODEL` variable | Permanent default | Terminal sessions |

If you work in Claude Desktop, use `/model`, because the flag and the environment variable apply to terminal sessions. Whichever method you choose, running `/status` inside Claude Code tells you at any time which model is currently in use.